# How the Brand Voice plugin teaches by example

Brand Voice is a Tribe AI plugin for Claude Cowork, kept in the partner-built folder of the GitHub repository anthropics/knowledge-work-plugins. One of its skills, brand-voice-enforcement, comes with a reference file named before-after-examples.md, which shows how brand voice enforcement turns generic content into on-brand output.

Each example in the file has three parts. A generic version comes first, labeled "Before (Generic)". The rewritten version follows under "After (Brand Voice Enforced)". A list headed "What Changed" then annotates the rewrite, explaining what is different and why. The content types treated this way include a cold outreach email, a follow-up email, an executive summary for an enterprise proposal, and a LinkedIn post.

The annotations use two kinds of vocabulary. Voice attributes name qualities of the writing, such as Confident, Data-driven, Direct and Approachable. Tone settings are three dials, each rated from low to high: formality, energy and technical depth. A single annotation line pairs a label with its evidence. In the cold outreach example, one line reads "Tone: Formality MEDIUM" and is explained as "professional but conversational".

All of the examples are written for a fictional B2B SaaS company and exist only as illustrations. The file instructs Claude that, during enforcement, every specific (data points, product names and metrics) must be replaced with data from the user's actual brand guidelines and context. A percentage or dollar amount in one of the sample rewrites therefore describes no real company and is not meant to be carried into a user's content.